**If I never set effort in my Claude API requests, what do I get? Will it stay the same when I swap Claude Opus 4.6 for a newer model?**

The default depends on the model, so a swap can change it. Effort is the parameter that steers adaptive thinking, the mode in which a Claude model decides how much to think. Its defaults on the Claude API are:

| Model | Default effort |
| :-- | :-- |
| Claude Opus 4.6 | `high` |
| Claude Fable 5.2 | `high` |
| Claude Opus 5.6 | `medium` |
| Claude Sonnet 5.6 | `medium` |
| Claude Haiku 5.5 | `medium` |

Switching from Claude Opus 4.6 to Claude Opus 5.6 with effort unset takes you from `high` to `medium`. Going to Claude Fable 5.2 leaves the default at `high`.